**Q: There's an odd `[⧉ …]` thing in my Claude Code prompt. What is it and how do I get rid of it?**

It is the IDE selection indicator, which shows that what you have selected in your editor is going along with the prompt. Claude Code 2.1.271, released September 14, 2026, changed the indicator to that `[⧉ …]` pill. The pill wrapped with the text you typed, whereas the earlier indicator squeezed multi-line prompts.

To remove it, delete the pill with Backspace. That does more than tidy the display: deleting it leaves the selection out. Keep the pill in place if you want the selection included with your prompt.